**Q: Is there any way to deploy to and look after my Railway apps without leaving Claude Code?**

Yes. The Railway plugin, listed on the Claude plugin marketplace, is built for this. It supplies two things: Railway agent skills and a hosted MCP server. According to its listing, these are for deploying, configuring, monitoring and troubleshooting apps and infrastructure on Railway from Claude Code. The scope therefore covers more than the deployment step. You can also change how an app is configured, watch how it is running, and investigate it when something breaks, all from Claude Code. A request such as "Deploy my app to Railway" is one of the listing's own example prompts.